**Why a TRES Finance commit is not watched until it completes**

Full-data commits in TRES Finance, which collect transaction history along with balances, can run for a long time. Checking on such a job over and over inside a chat, with the conversation held until it ends, becomes painful for the longest runs. Those two reasons are given for a deliberate design choice: trigger the commit and stop there, with no wait for it to finish. The choice applies to version 1 of the TRES Finance plugin's tres-data-collection-commit skill.